**Finding a shared Claude project and changing access later**

*A coworker says she shared her project with me yesterday. Where do I look? Separately, can I take back access to one I created and shared?*

On Claude Team and Enterprise plans, open the **Shared with me** tab, which lists the classic projects other people have shared with you. Check your inbox too, since an email notification goes out when someone shares a project with you.

As for your own project, yes. Project creators can remove a person's access or modify their permissions as needed, such as moving someone from "Can edit" to "Can view". This applies to classic projects, since projects on the new version (beta) can't be shared with other members.